**Q: My phone was controlling a Claude Code session and then Remote Control just quit and asked me to log in. Why does it depend on my login once it's already connected?**

A live Remote Control connection in Claude Code doesn't run on a permanent credential. It runs on short-lived credentials, and Claude Code uses your saved claude.ai login both to get them and to renew them. Two things end that arrangement: claude.ai stops accepting the saved login, or Claude Code has no saved login left. In either case Claude Code stops Remote Control and you have to sign in again. This can happen during the initial connection or much later, at the moment the credentials come up for renewal.